Oren stepped away while Claude Code worked on its own through an API migration. He returns to a stopped session and a warning that starts with `Goal cleared after an unrecoverable error`. He isn't sure whether to wait or act.

He needs to act. The migration was running under `/goal`, the Claude Code command that sets a completion condition and keeps Claude working toward it. When a turn fails on an error that won't clear until the user fixes it, Claude Code clears the goal and prints this warning. The warning names the cause and ends with `Run /goal again to continue`.

Oren reads the cause, fixes it, and then sets the goal again with `/goal <condition>`, filling in his migration condition. Only errors that the user has to fix clear a goal. After any other error, the goal stays set.